**We renamed `acme/api` to `acme/api-v1` and created a fresh `acme/api`. Which one does my list mean?**

*The Claude Tag Bundle held `acme/api` before all this.*

The write access list that you send to Update Bundle Repositories decides the outcome. Sending `["acme/api"]` returns `repository_renamed`, mapping `acme/api` to `acme/api-v1`. Sending `["acme/api-v1"]` changes nothing. Sending both names grants both repositories.

Granting only the repository that took the name needs two requests. First:

```json
{"repositories": ["acme/api", "acme/api-v1"]}
```

Then:

```json
{"repositories": ["acme/api"]}
```

Between the two requests, the Bundle grants write access to both repositories. The Claude Tag API is in beta and is available only to Claude Enterprise organizations.